**Code review: a Claude Code setup script for WSL2**

A teammate proposed this script for a new WSL2 machine, noting that no browser had opened at login and that pasting the code did nothing:

```bash
mkdir -p ~/.claude
scp oldbox:~/.claude/.credentials.json ~/.claude/
claude
```

**Comment 1: remove the copy.** The `scp` line carries a saved Claude Code login from one machine to another. A copied login is one of the things to check when `Login expired` keeps appearing. The remedy is to run `/login` on each machine, including `oldbox` if this script has already run, and to stop copying the file.

**Comment 2: solve the missing browser directly.** On WSL2, Claude Code can open the Windows browser when the `BROWSER` environment variable holds that browser's path. Suggested replacement, with Chrome as the example:

```bash
export BROWSER="/mnt/c/Program Files/Google/Chrome/Application/chrome.exe"
claude
```

**Comment 3: document the paste workaround.** When sign-in ends with a login code shown in the browser and the interactive prompt ignores the paste, the terminal's paste binding likely isn't reaching the input field. Two options belong in the script's notes. One is the terminal's alternate shortcut, often right-click or Shift+Insert in Windows Terminal. The other is this command, which reads the code from standard input:

```bash
claude auth login
```

Mention that this fallback is not limited to WSL2. It applies on native Windows and in any terminal where pasting into the interactive prompt fails.